A tool result on the Claude API does not always land in Claude's context. When the call comes from a script that Claude wrote and that is running in the code execution container, the result is handed back to that script. The container pauses for the call, which may be executed on the client side or on the server side. This routing of results to running code is part of programmatic tool calling (PTC).